**What exactly is Android-MCP? I came across the name while browsing the Claude marketplace.**

Android-MCP is a lightweight, open-source MCP server for the Android operating system. Its job is to act as a bridge between AI agents and Android devices: it runs as an MCP server, and an agent driven by a large language model (LLM) uses it to carry out tasks on the device. The Claude marketplace lists it under the tagline "Lightweight MCP Server for Android Operating System" and gives it an "Add to Claude" option. The listing names app navigation, UI interaction and automated QA testing as examples of what an agent can do through it.